Storage is ready for a logistics company's listed connector, and Bram has been told to get Claude permitted to send shipping labels there. He isn't sure whom to ask.

File transfers for Claude connectors need Anthropic's approval of the file hosts, the hosts that Claude sends files to or gets files from. Bram requests it in the developer portal, signed in with an account that can manage the listing:

1. Go to claude.ai/directory/manage, open the connector, and select the **Settings** tab.
2. Under **File hosts**, click the **Add hosts** (**+**) button.
3. Enter the full name of each host.
4. Click the **Submit for review** button.

If **File hosts** says that requests aren't available for his organization, he emails the listing's name and hosts to `directory@anthropic.com` instead.